**Five references deep, anywhere in the sandbox**

One file read in a Claude Managed Agents (beta) cloud environment can bring in files the agent never asked for. An instruction file may point to `@docs/setup.md`, which may point onward, and the chain is followed up to five references. A reference is not confined to the project: `@/etc/hosts` is a valid target. The chain starts from instruction files located beside the file being read or in its parent directories, as far up as the sandbox's working directory. Short of disabling `read`, nothing turns it off. Those starting files are `CLAUDE.md` and `AGENTS.md`.